Three lines is the most a comment may run on a non-public symbol in the Anthropic SDK for Java before a reviewer reports it. A comment that only says again what the code already says is reported too. Both count as Important, alongside functional bugs, under the instructions in REVIEW.md in the anthropics/anthropic-sdk-java GitHub repository.